**Q: I've run plenty of AWS pipelines. Apart from the container runtime, what supporting services does the riv2025-long-horizon-coding-agent-demo harness lean on for logging, secrets, state and hosting?**

The harness, which is the system that runs the agent in this archived Anthropic repository, assigns those jobs as follows:

- **Observability:** AWS Distro for OpenTelemetry (ADOT) and CloudWatch Logs.
- **Infrastructure:** AWS CDK (TypeScript) and CloudFormation.
- **Container registry:** Amazon ECR.
- **Secrets:** AWS Secrets Manager.
- **State coordination:** AWS SSM Parameter Store.
- **Frontend hosting:** S3 + CloudFront.

CI/CD runs on GitHub Actions, with five workflows, and Playwright handles the harness's end-to-end tests. This list describes the harness only; the app that the agent generates, called Canopy, has its own separate stack.